**Briefing: How Legal Builder Hub Keeps Users Informed**

*What is the plugin?* Legal Builder Hub, listed in the Claude marketplace at claude.com/marketplace/plugins/legal-builder-hub, locates community legal skills, evaluates them, and installs them. Its listing describes "a security review gate before anything lands in your environment."

*How does a user hear about new or updated skills?* That is the job of registry-sync, a periodic check of the watched registries, the registries of community skills that the hub follows. It looks for skills that are new and for skills that have been updated, and it posts notifications in line with the user's update preferences. It can run on a schedule, and the phrases "sync registries" and "anything new" also trigger it.

*Can the plugin point out a skill that fits the work at hand?* The related-skills-surfacer skill does this. Drawing on recent activity in other plugins, it checks whether the community has already built something relevant to a task. When there is such a skill, it is mentioned once and in a non-intrusive way.

*How do these two components differ?* The input to registry-sync is the state of the registries, and its output is a notification about what has appeared or changed there. The input to related-skills-surfacer is what has recently been happening in the user's other plugins, and its output is a single suggestion tied to a task.

*Do they install anything?* As described in the listing, one posts notifications and the other makes suggestions. Installing is part of the plugin's wider purpose, and the security review gate comes before a skill enters the user's environment.